**Which Claude Code sandbox options could my engineers flip to weaken it, and can I lock all of them?**

You can lock some but not all. In managed settings, which the platform team deploys and an engineer's settings can't override, set these keys to `false` so nobody's own settings can turn them on:

```json
{
  "sandbox": {
    "enabled": true,
    "enableWeakerNestedSandbox": false,
    "enableWeakerNetworkIsolation": false,
    "allowAppleEvents": false,
    "allowNestedUserNamespaces": false,
    "network": {
      "allowAllUnixSockets": false,
      "allowLocalBinding": false
    }
  }
}
```

Most of the other settings that loosen the sandbox have no managed-only lock, so engineers can still change them in their own settings. Two examples are `sandbox.excludedCommands`, which runs commands outside the sandbox, and `sandbox.filesystem.allowWrite`, which lets sandboxed commands write to additional paths.